For a support agent to scroll a customer's page during a cobrowse session, the capability has to be turned on in the SDK settings, and it can be made subject to the customer's approval. That approval requirement comes from `enableCustomerConsent: true`, while scrolling is named by `'scroll_page'` in the `remoteAssistTypes` array. The Zoom Cobrowse SDK calls the feature remote assist, and the Zoom plugin's get-started guide configures it as follows:

```javascript
remoteAssist: {
  enable: true,
  enableCustomerConsent: true,
  remoteAssistTypes: ['scroll_page']
}
```